Lesson planning, personalized student feedback and the creation of engaging student content are the jobs that one small North American education company handles with Claude. Its product serves both teachers and students in K-12 schools, and the Anthropic product it relies on is the Claude Platform. The company is MagicSchool, which Anthropic's customer case study describes as an AI copilot for educators and students.